Batch processing and US-only inference are two Claude Platform options that change what a workload costs. Batch processing, which handles large volumes of requests asynchronously, saves 50%. US-only inference is available for workloads that need to run in the US, and it is priced at 1.1x for input and output tokens.